**Runbook: operating long-lived Claude Managed Agents sessions**

*Scope.* This runbook is for services that keep one Claude Managed Agents (beta) session per project and return to it over days or months.

**1. Record two values when work starts.** Store the session ID and the date on which the session's sandbox was created. The sandbox is where the agent's files and installed packages live.

**2. Resume with a normal message.** Sessions persist between interactions, so continuing an idle one takes an ordinary `user.message` addressed to the stored ID. In Python:

```python
client.beta.sessions.events.send(
    stored_session_id,
    events=[
        {
            "type": "user.message",
            "content": [
                {"type": "text", "text": "Update the sales charts you built last week."},
            ],
        },
    ],
)
```

**3. Expect the files to be there, inside the window.** When the session goes idle, the platform checkpoints the sandbox. The checkpoint holds the full state: the filesystem, installed packages, and whatever files the agent created.

**4. Track the 30-day limit.** Sandbox state is preserved for 30 days, counted from the sandbox's creation. Daily use does not extend the period, so a busy session and a quiet one reach the limit on the same schedule.

**5. Save artifacts before the limit.** If later work depends on sandbox contents, such as the charts and the scripts that produce them, have the agent write the important artifacts to outputs before the 30 days end.

**6. Know what a late resume finds.** After the window, files and installed tools are unrecoverable, and the resumed session starts from a fresh sandbox. The conversation history follows a separate rule and remains until you delete the session. The earlier messages about the charts will still be in the history even though the chart files are gone from the sandbox.